**The customer-escalation skill: purpose and outline**

Anthropic's GitHub repository anthropics/knowledge-work-plugins includes a customer-support plugin, and one of that plugin's skills is customer-escalation. An escalation is the handing of an issue from support to another team that is better placed to act on it. The skill turns a support issue into a structured escalation brief for engineering, product, or leadership. To do so it collects context, organizes reproduction steps, assesses the business impact, and identifies the right escalation target.

Four situations are named as reasons to use the skill. A bug may need engineering attention beyond what normal support provides. Several customers may be reporting the same issue. A customer may be threatening to churn, that is, to leave. Or an issue may have sat unresolved past its SLA, the service-level agreement that sets how long resolution should take.

The skill is called as a slash command. The issue description comes first, and the customer name or account in square brackets is optional:

```
/customer-escalation <issue description> [customer name or account]
```

One of the usage examples names a whole customer segment inside the description:

```
/customer-escalation SSO login loop affecting all Enterprise customers
```

Once invoked, the skill has Claude work through seven steps in order:

1. Understand the issue.
2. Gather context.
3. Assess business impact.
4. Determine the escalation target.
5. Structure reproduction steps, a step that applies to bugs.
6. Generate the escalation brief.
7. Offer next steps.

The first five steps prepare the material, the sixth produces the document itself, and the seventh concerns what happens after the brief exists.